**Can Harvey write a first draft, or does it only edit what you give it?**

It can write the first draft. Harvey, the legal AI platform powered by Claude, lists drafting as one of its features on the Claude Marketplace, where it says you can ask for a first draft of any legal document. The examples given are a contract, a brief, a memo, or a filing. According to the listing, Harvey draws on your firm's precedents when it drafts and adapts the document to the matter at hand, with the stated aim that "lawyers start with something real." The listing frames the result as a starting point for the lawyer, since it calls the output a first draft.